**Enabling HIPAA on Claude without a sales or legal cycle**

An eligible organization on a Claude Enterprise plan doesn't have to go through sales or legal, or send back signed paperwork, to enable HIPAA. The whole process runs in organization settings. One limit applies: the agreement's terms are standard, and the self-serve version allows no modifications. What makes this route possible is that the Business Associate Agreement (BAA) is included in the enablement flow as click-to-accept.